**Letting real work drive the next Skill revision**

Real workflows are where an established Agent Skill should be exercised when the goal is to improve it. A Claude instance carrying the Skill, called Claude B, receives actual tasks rather than test scenarios, such as a regional sales report. The developer records struggles, successes and surprising choices. Those notes, together with the present `SKILL.md`, go to Claude A, the instance acting as the expert on refinement. Its changes are applied, and Claude B is tried again on comparable requests. Continuing this as usage brings new situations is the observe-refine-test cycle.